The Claude Admin API had methods in ten areas leave beta in the SDK and `ant` CLI releases of September 30, 2026. The areas were organization info, members, invites, workspaces, API keys, rate limits, service accounts, workload identity federation, customer-managed encryption keys, and compliance settings. In those releases the methods were called under `client.organization` in the SDKs and under `ant organization` in the CLI.